**`session.error`: the check between syncing and downloading**

`session.error` is the event type to query in the middle step of retrieving an agent's files from a self-hosted Claude Managed Agents server, whose Files API is in preview. Once the wait for outputs to sync is over, and before any download starts, list the session's events of this type. They report outputs that the server was unable to store. The request carries two betas, `managed-agents-2026-04-01` and `self-hosted-files-2026-12-09`.